Switching off individual tools for a Claude Managed Agents agent in Terraform means naming each tool as a key. With Anthropic's beta provider, those entries go in the `configs` list of the `agent_toolset_20260401` toolset, next to `default_config`, on the `anthropic_beta_agent` resource. The model is also an object here, not a bare string.

```hcl
resource "anthropic_beta_agent" "reviewer" {
  name  = "Reviewer"
  model = { id = "claude-opus-5-6" }
  tools = [{
    agent_toolset_20260401 = {
      default_config = { permission_policy = { auto = {} } }
      configs = [
        { web_fetch = { enabled = false } },
        { web_search = { enabled = false } },
      ]
    }
  }]
}
```